"Update the database however seems best" was the only direction a pet-sitting marketplace gave Claude for schema changes. The lead developer now wants each migration done identically, with verification and backup every time.

In an Agent Skill on Claude Platform, a database migration is a low-freedom task. It resembles a narrow bridge with cliffs on both sides, where only one way forward is safe, so the Skill supplies guardrails and exact instructions:

````markdown
## Database migration

Run exactly this script:

```bash
python scripts/migrate.py --verify --backup
```

Do not modify the command or add additional flags.
````

The section names a single command and forbids both changing it and adding flags. Low freedom like this suits operations that are fragile and error-prone, cases where consistency is critical, and cases where a specific sequence must be followed.